**Q: Hi! Right after I rolled out our managed settings file, developers started telling me Claude Desktop won't start WSL sessions anymore. Did I break something, and how do I get them back?**

Nothing is broken. Claude Desktop turns WSL sessions off by default on any device it detects as organization-managed, and the existence of `C:\Program Files\ClaudeCode\managed-settings.json` is one example of what triggers that.

To enable them, deploy a Windows registry policy, which needs Claude Desktop v1.19367.0 or later. Create a value named `disableWslSessions` under `HKLM\SOFTWARE\Policies\Claude` and set it to either the `REG_SZ` string `false` or the `REG_DWORD` `0`:

```
reg add HKLM\SOFTWARE\Policies\Claude /v disableWslSessions /t REG_DWORD /d 0
```

Writing to HKLM takes administrator privileges. Putting the value under HKCU doesn't enable WSL sessions.